Imagine a service that runs agent sessions on its own server and also sends one-off prompts to produce short summaries. A single SDK client can't handle both jobs. The summary calls belong to the Messages API, which a self-hosted Claude Managed Agents server rejects with `404`, as it does any API outside Managed Agents. Route those calls through a second SDK client aimed at the Claude API or at your inference provider.